Each time a new AI model is announced, the head of an immunology core facility gets forwarded its headline test scores along with the question, "Should we switch?" She has no way to answer, because none of those scores measure the tasks her staff perform.

The Claude Academy course AI Fluency for Scientists (beta) takes the same view: new models come out often, and their public scores say little about one's own work. Its section "Set benchmarks for the progress that matters to you" gives a repeatable way to measure whether AI is improving at the tasks the learner cares about. She would also decide in advance what to do when it is. With her own benchmark built, she could tell in minutes whether a new model is better at her work.